Imagining oneself as an employer deciding how employees should use AI is one way for a student to look at AI use from another angle. Students can likewise ask how they would want classmates to use it, how they would react to a professor using it in various ways, and which uses by other people would make them uncomfortable. These prompts come from Foundation Building, in the Lesson 5 exercise of Claude Academy's AI Fluency for Students course.